In a warehouse operations agent built on `claude-opus-5-6`, a stock recount finished, yet Claude told the user about odd text in another tool's output and then waited. No error came back from the API.

The agent uses async tools on the Claude Messages API. The slow `recount_stock` call first got a `tool_result` with `status: "running"`, and its outcome followed as a late result, a second `tool_result` for the same call. The loop sent that late result together with a response whose `stop_reason` was `pause_turn` and which held an unfinished MCP connector call.

The API accepts a late result with such a paused response, whether the unfinished call belongs to a server tool or the MCP connector. Claude might treat it as text in the other tool's output, though. The fix is to send the paused response back with no `user` message, then deliver the recount after the next response that isn't paused.